# A Short Lesson: Using Claude to Fix Problems with Claude

When a control in Claude looks unfamiliar or an answer disappoints, Claude itself can help. Three cases show how.

**Case one: an unknown option.** Marcus notices Research in the + menu and asks, "What does Research do, and when would I use it instead of web search?" Asking how a feature works is a legitimate request. The facts he needs are that Research runs many searches, returns a single brief with citations, and is available on paid plans. It takes minutes, so it should be kept for big questions.

**Case two: a flat answer.** Lena asked about her sales figures and received an unhelpful paragraph. Plain text is Claude's default form, but it is one of several, alongside inline visuals, artifacts, downloadable files and cards. What she wanted was a picture of the trend. Typing "chart this data" gets an inline visual, drawn within the response beside the text. Diagrams and interactive explainers come the same way, for example after "show me how this works."

Had Lena been unsure what to ask for, she could have sent this:

> Ask me questions about what I'm trying to do, then write me a better prompt.

She could also have said that the answer wasn't quite right, and Claude would have adjusted. Attaching documents gives Claude more to work from.

**Case three: a button with no obvious purpose.** Omar doesn't recognize something on his screen. Because Claude reads images, he can drop a screenshot of any Claude screen into the chat and ask what the item does.